The `type`, `rbac_group_id` and `user_id` fields of a member object have recognizable values in the example response of List RBAC Group Members, a beta Claude API endpoint for Claude Enterprise organizations only. The `type` is `"rbac_group_member"`, the group ID starts with `rbac_group_`, and the user ID starts with `user_`:

```json
"rbac_group_id": "rbac_group_012rppKaSVsmTo6NqRDXQXNF",
"type": "rbac_group_member",
"user_id": "user_01WxYzAbCdEfGhJkMnPqRsTu"
```